Dictionaries go in and models come out when you call Claude through the Anthropic Python SDK. The nested parameters you send are typed as `TypedDict`s, and what returns is a Pydantic model. To turn that model into JSON text, call `message.to_json()`. For a regular dictionary, call `message.to_dict()`.

```python
from anthropic import Anthropic

client = Anthropic()

message = client.messages.create(
    max_tokens=1024,
    messages=[{"role": "user", "content": "Hello, Claude"}],
    model="claude-opus-5-6",
)
print(message.to_json())
print(message.to_dict())
```